**Which setting wins when two seem to disagree?**

Reviewing a pull request for a legal-template search tool, an engineer stops at this Claude Managed Agents (beta) configuration, which appears to say both off and on:

```json
{
  "type": "agent_toolset_20260401",
  "default_config": { "enabled": false },
  "configs": [
    { "name": "grep", "enabled": true }
  ]
}
```

Nothing conflicts here. In the built-in toolset `agent_toolset_20260401`, `default_config` sets the baseline for every tool in the set, and `configs` holds per-tool entries that override that baseline. The more specific setting wins. So `grep`, the regex text search tool, is available to the agent, while the remaining seven tools have no entry of their own and follow the baseline, which turns them off.